`DIR/extra_q{k}.md` is the name pattern for extra query files in `/math-proof:siege`, a skill of the math-proof plugin; `DIR` is the run directory and `k` a number. When a draft or refine brief (the instructions for that judge step) allows it, the judge sub-agent may write up to 3 such files, using the next unused numbers. The budget for the whole run is 10, so once `DIR/extra_q10.md` exists no more may be written.